# Spec sheet with commentary: Claude Managed Agents at a glance

| Property | Value |
| --- | --- |
| Purpose | Building autonomous agents |
| Status | Beta |
| Beta header | `managed-agents-2026-04-01` |
| Zero data retention (ZDR) | Not eligible, with one exception |
| Transcript lifetime | Until you delete it |

**On status.** The beta label is not limited to one platform. It applies on the Claude API, on Amazon Bedrock, on Claude Platform on AWS, and on Claude Models on Google Cloud (Anthropic managed). Those four are where the feature is offered.

**On retention.** A session is a running agent instance, and sessions are stateful resources. That is why a transcript remains in place until you remove it, and why the feature falls outside ZDR eligibility. The exception covers self-hosted Managed Agents under Legacy ZDR and nothing else.

**On newer models.** An agent names one model. The supported Fable, Mythos and 5-series IDs are grouped here by family:

| Family | Supported IDs |
| --- | --- |
| Fable | `claude-fable-5-2`, `claude-fable-5-1`, `claude-fable-5` |
| Mythos | `claude-mythos-5-2`, `claude-mythos-5-1`, `claude-mythos-5`, `claude-mythos-preview` |
| Opus | `claude-opus-5-6`, `claude-opus-5-5`, `claude-opus-5` |
| Sonnet | `claude-sonnet-5-6`, `claude-sonnet-5-5`, `claude-sonnet-5` |
| Haiku | `claude-haiku-5-5` |

Two patterns make the table easier to recall. Fable and Mythos share the suffixes `-5-2`, `-5-1` and `-5`, with Mythos adding a preview ID. Opus and Sonnet share `-5-6`, `-5-5` and `-5`, while the 5-series Haiku appears only as `claude-haiku-5-5`. Several Claude 4-series models are supported too and are not shown in this table.